Kwame, a site reliability engineer, is writing error handling for a script that takes retired bots out of workspaces in his company's Anthropic organization. His draft logs only the HTTP status, and he wonders whether a bare "403" in the log will be enough to work from.

For the Claude API's Delete Service Account Workspace Member endpoint, `DELETE /v1/organizations/workspaces/{workspace_id}/service_accounts/{service_account_id}`, the response body can say more. The endpoint can return HTTP 403 with the code `sandbox_egress_restricted`, which appears as the value of `error.details.error_code`.

Kwame has the script read that field and log it next to the status. He keeps a fallback branch too, because the general HTTP errors that any method can return also apply to this endpoint, and an archived workspace returns 400.